An associate dean reviewing the law school's clinical programs asks why the first weeks of each term produce so little casework. The `ramp` skill in the legal-clinic plugin of Anthropic's anthropics/claude-for-legal repository offers an explanation as its own rationale: "Every semester, the clinic loses its entire workforce and rebuilds from scratch."

By the skill's account, incoming students aren't useful until they have learned four things: procedures, case management, filing conventions and practice-area basics. Traditionally, it says, that learning takes weeks of reading PDFs, along with asking the professor the same questions every semester.

The skill's response is a guided walkthrough that students start with `/legal-clinic:ramp`. It teaches the professor's uploaded handbook, filing guides and local rules interactively and adds practice exercises before a real client is on the line.